Finding out how much plan usage remains in Adspirer Marketing Analytics, a Claude marketplace plugin, and which ad accounts, Google Analytics 4 (GA4) properties, Search Console sites and Tag Manager containers are linked, takes one command:

```
/status
```

Making those connections in the first place, for ad platforms, GA4, Search Console and Tag Manager, then choosing what to report on and getting a first read-only look, is done with a different command:

```
/setup
```